**My Python driver for Claude's browser use tool only needs a couple of actions. Is there anything I have to implement regardless?**

Yes: the state report, which every driver for the beta browser toolset needs. It lists all open tabs and what changed since the previous report. In the Python SDK it is the `_browser_state(self, context)` method, and it returns a `BetaBrowserState` with `tabs` and `state_changes`. Each tab is a `BetaBrowserStateTabEntryParam` carrying `tab_id`, `title`, `url`, and a boolean `active`.

```python
def _browser_state(self, context: BetaToolsetCallContext) -> BetaBrowserState:
    return BetaBrowserState(
        tabs=[
            BetaBrowserStateTabEntryParam(
                tab_id=tab.id,
                title=tab.title,
                url=tab.url,
                active=tab.id == self.backend.active,
            )
            for tab in self.backend.tabs()
        ],
        state_changes=self.backend.drain_changes(),
    )
```

`self.backend` is your own browser automation wrapper, so its method names are yours to choose.